Declaring one of Anthropic's own tools in Go usually needs no tool name or type string, and an empty struct literal is enough. This works because the Anthropic Go SDK gives the `Name` and `Type` fields `constant.*` types that marshal properly at their zero value. Only the tool-search params differ, with a `Type` you must fill in. Look for structs with a version suffix followed by `Param`, such as `ToolTextEditor20250728Param`.

```go
tools := []anthropic.ToolUnionParam{
    {OfTextEditor20250728: &anthropic.ToolTextEditor20250728Param{}},
}
```